A data analyst asks Claude Code to read several big files, then wonders how much of the conversation's capacity that one request consumed. The Token Weather mod, from the anthropics/claude-code-playground repository, puts the answer in a band above the prompt after each turn. Its README gives this example line:

```text
 ☂  Showers  67% of context  134.4k / 200k   last turns ▁▂█  ▲ +98.3k last turn
```

Read from left to right, the band holds a weather icon and word for how full the context window is, the percentage used, and the tokens used out of the window (134.4k of 200k here). Next comes a chart of the last 12 turns drawn with block characters. The final piece, `▲ +98.3k last turn`, is what the analyst was after: how much the latest turn added.